A night-shift analyst spends each alert the same way: pull the full details, look up every suspicious item with outside services, write a summary, and mail it. He wonders how to phrase that as a single request.

The CrowdStrike Falcon Fusion plugin's Claude marketplace listing gives this example prompt: "Generate a Falcon Fusion workflow that will trigger from a Falcon Next-Gen SIEM detection. The workflow should hydrate the detection using an event query to get the full details of the detection. If a user, host, domain, url, file indicator, or ip indicator is found, enrich each in parallel using HTTP calls to VirusTotal or DomainTools. Summarize the enrichment across all the threat intelligence providers using an LLM completion action and then send an email formatted in HTML." The prompt names a trigger, a query, parallel enrichment, a summary and an output.